**Which bit of the Claude Academy API course deals with sending Claude pictures and PDFs? I'd like caching too, if it's in there.**

All three are in one place: the "Features of Claude" module of "Building with the Claude API" on Claude Academy. Image support and PDF support each have a lesson. Caching gets three: Prompt caching, Rules of prompt caching, and Prompt caching in action. The same module also teaches extended thinking, citations, and code execution together with the Files API. It comes after the RAG and Agentic Search module and closes with a quiz on features of Claude.